**Got a `results.sarif`. How do I run Claude Security's triage on it, and from which folder?**

Start Claude Code in the directory that the file paths in your findings are relative to. That's usually the root of your repository. Then give the Claude Security plugin the list's path:

```text
/claude-security triage results.sarif
```

This runs Vulnerability Triage, which checks whether the listed findings hold up against your code. Use it only on a list from a source you trust.

Prepare your checkout first if you expect to want patches afterward. The list itself should be the only uncommitted or untracked thing in the repository when you start.